**Self-hosted Claude Managed Agents release upgrade plus the Agent Sandbox `v1beta1` move: what decides the order?**

Your GKE version does, and the dividing line is 1.36.3-gke.1767000.

- **Earlier than 1.36.3-gke.1767000:** Complete the release upgrade first. Start the move only once you're sure that you'll keep the new release. The move begins with a cluster upgrade, and GKE can't return to 1.35, which a rollback to release 0.16.0 or earlier needs.
- **1.36.3-gke.1767000 or later:** Upgrade the server chart (`cma-server`). Then skip the upgrade guide's `helm upgrade` for the sandbox chart and follow your GKE version's migration path instead. Before 1.37.2-gke.1325000, that path is to hold upgrades and move immediately. From 1.37.2-gke.1325000, it's to recover the cluster and not start with the move.